A Claude Code user who is blocked from creating or running cloud scheduled tasks by an organization setting needs a Team or Enterprise Owner. The Owner is the person to ask about the **Scheduled tasks** toggle, found at claude.ai/admin-settings/capabilities under **Organization settings > Capabilities > Remote sessions**. No CLI flag, environment variable or local setting enables the feature. While it is off, claude.ai reports either "Scheduled tasks are off for your organization" or "Routines are off for your organization", followed by a sentence about the admin.